**Briefing: what a finished data pack must contain**

*Subject.* The datapack-builder skill belongs to the investment-banking plugin in Anthropic's financial-services GitHub repository. It produces data packs, standardized Excel workbooks for private equity, investment banking and asset management.

*The gate before delivery.* The skill instructs Claude to complete a final delivery checklist before handing over a data pack. Seven areas make up the checklist: structure, data accuracy, formatting of years and numbers, professional formatting standards, content completeness, documentation and final output. This briefing covers structure, content and the output file.

*Structure.* All required tabs have to be present and arranged in logical sequence. Each tab needs a clear header and title. The executive summary must be concise enough to fit on one page.

*Content.* The income statement, balance sheet and cash flow statement (IS, BS and CF) must be complete, and operating metrics must be captured comprehensively. Normalization adjustments, such as add-backs to EBITDA for non-recurring charges, are to be documented, and assumptions clearly stated. Three narrative elements have their own tests: the executive summary should be clear, concise and impactful, the investment highlights should be compelling, and the market analysis should provide context. The executive summary is therefore checked twice, once for length under structure and once for quality under content.

*Output.* The workbook is named according to the convention `CompanyName_DataPack_YYYY-MM-DD.xlsx`. It is saved to outputs, and all quality control checks must have passed.